**How Claude samples once the sampling fields are gone from a request**

A team whose `2023-06-01` requests never set any sampling values will see the same sampling after moving to Claude API version `2026-10-21`. So will anyone calling a model that accepts nothing but the defaults, a group that includes Claude 4.7 and later models. The reason is that the new version applies the default values of the removed parameters, `temperature` (1.0), `top_p` and `top_k`, to every Messages request.